# Pull request description: reorganize the tool layer of our Claude warehouse assistant

**Summary.** This change sorts the assistant's capabilities by the Claude Platform feature that fits each one.

**Inventory lookups remain custom tools.** A custom tool is defined by a name, a description and an input schema. Claude asks to call it, and our code is what runs it and returns the result. The descriptions were rewritten for clarity; the handlers are unchanged.

**Bin audits move to programmatic tool calling.** An audit checks hundreds of bins, and until now each check was its own model round trip. With programmatic tool calling, Claude calls our tools from code in the code execution container instead.

**The reorder tool is no longer spliced into the tools array.** We used to insert it when a supervisor joined the chat. Mid-conversation tool changes offer or withdraw a tool partway through a conversation while the tools array stays as it is, so the cached prompt prefix remains valid.

**MCP access is split in two.**
- The carrier's tracking server is remote and we only need its tools. The MCP connector lets Claude call them without an MCP client of ours, so that client code is deleted.
- The label-printer server is local, so we keep running our own client for it. Client-side MCP helpers in the SDK now do the conversion between MCP types and Claude API types.

**Report generation moves to Agent Skills.** Skills are reusable packages of instructions, metadata and optional scripts. Anthropic's pre-built ones cover PowerPoint, Excel, Word and PDF files, so the weekly stock sheet uses the Excel skill. Our pallet-naming rules become a Custom Skill, which we write and upload to our workspace.